**What is the "Refinement & Structure" stage of Anthropic's doc-coauthoring skill supposed to accomplish?**

Its stated goal is to "Build the document section by section through brainstorming, curation, and iterative refinement." The doc-coauthoring skill lives in Anthropic's anthropics/skills GitHub repository. A skill is a folder of instructions, scripts and resources that Claude loads for a specialized task, and this one guides a user through writing a proposal, technical spec, decision doc or similar document. Refinement & Structure is Stage 2 of three. It follows Context Gathering, where the user shares background, and precedes Reader Testing, where a fresh Claude with no context checks the document. In Stage 2, Claude proposes options for each section, the user chooses among them, and the drafted text is then improved through repeated edits.